**Q: New to this. What do I install, and which model gets used, if I follow the Claude Cookbook example where a coordinator runs a team of specialist agents?**

The multiagent recipe for Claude Managed Agents (May 3, 2026) uses the Anthropic Python SDK at version 0.121.0 or later, plus `python-dotenv`:

```bash
pip install -qU "anthropic>=0.121.0" python-dotenv
```

It then creates the client and picks the models:

```python
import os
import anthropic
from dotenv import load_dotenv

load_dotenv()
BETAS = ["managed-agents-2026-04-01"]
MODEL = os.environ.get("COOKBOOK_MODEL", "claude-opus-5")
ADVISOR_MODEL = os.environ.get("COOKBOOK_ADVISOR_MODEL", "claude-opus-5")
client = anthropic.Anthropic()
```

Both the agents' model and the advisor's model default to `claude-opus-5`, and each can be overridden through its environment variable. The advisor is the model that the coordinator consults before writing. `BETAS` is there because the multiagent config is part of the Managed Agents beta.